The GitHub repository anthropics/courses holds Anthropic's educational courses, five of them according to its README. Anthropic suggests taking them in a set order: Anthropic API fundamentals first, then the Prompt engineering interactive tutorial, followed by Real world prompting, Prompt evaluations and finally Tool use. The opening course teaches the essentials of working with the Claude SDK, such as getting an API key and streaming responses, and the last one teaches how to implement tool use in workflows with Claude.